`anthropic_beta_vault` supports import in the Anthropic Terraform provider (public beta). An existing vault, which stores credentials for agents to use during sessions, can be imported with the `terraform import` command. The command takes the resource address followed by the vault's ID, shown here as the placeholder `<vault_id>`:

```shell
terraform import anthropic_beta_vault.example_beta_vault '<vault_id>'
```